An administrator writing Claude Code plugin policy refers to plugin marketplaces, the catalogs from which Claude Code installs plugins, through `source` values. One example of such a value is `{ "source": "github", "repo": "your-org/stable-tools" }`, written inside a marketplace entry that registers the catalog on a machine. Three settings keys take marketplace `source` values: `blockedMarketplaces`, `strictKnownMarketplaces`, and `extraKnownMarketplaces`, the last being the key that registers a marketplace.